**Reusing a product manual across sessions**

Picture a support tool in which every new agent session needs to read the same product manual. On self-hosted Claude Managed Agents, the client doesn't have to upload the manual each time. It uploads the manual once and afterward cites its ID in a `document` block (a screenshot would go in an `image` block). Your server adds the file to that session's model requests. The feature that makes this work is the Files API, in preview and active only after a file store is provided.